**Restarted ngrok while developing my Zoom App. I only need to fix the Home URL in Marketplace, right?**

No, there are four places to update. The zoom-apps-sdk skill in the partner-built Zoom plugin for Claude notes that free ngrok URLs change on restart, and after each change you must update these Zoom Marketplace settings:

1. Home URL
2. Redirect URL
3. OAuth Allow List
4. Domain Allow List

The Domain Allow List is an easy one to miss, because the same skill says that an app URL absent from the domain allowlist makes Zoom show a blank panel with no error. To avoid repeating all four edits after every restart, the skill suggests considering ngrok's paid plan, which gives a stable subdomain.